**Intercepting a tool call or a request**

Database administrator Kenji watches Claude Code closely whenever it works near his migration scripts, ready to interrupt. What he wants is for the action to wait while he answers a question of his own design.

Claude Code mods can do this. A mod is a plugin of JavaScript or TypeScript event handlers that runs inside Claude Code, which lets it step into a tool call or a request. It can hold a tool call while it asks the user a question, which is Kenji's case. It can also answer a tool call without running the tool at all, or send one request to a different model. Kenji can describe the question and the calls it should apply to in a Claude Code session and let Claude write the mod. The result is code that runs with his permissions.